Among the test fixtures of Anthropic's On-Call Kit is an invented chat thread that follows one CI alert from firing to resolution. An alerts bot reports that `runner-orphans` is firing. An on-call engineer claims it, looks into it, names the root cause, fixes it and closes the incident after metrics are back to baseline. None of this happened: the engineer, the dates and the technical particulars are all fictional, and the file is marked as such. This thread is INC-2028, stored at `test-fixtures/corpus/threads/INC-2028.md` in the `anthropics/oncall-kit` repository.